**Work done while the user is away**

A commuter on a train could have a morning briefing prepared. A developer could have code edited in the IDE, tests run and a pull request put up. A 3D printing project could keep advancing in line with its initial plan. Anthropic gave these as cases of Claude using a computer for an absent user, made possible by pairing computer use, Claude's control of the screen, with Dispatch, the phone-based task feature later retired in Claude Cowork.